Kwame's platform team at a retailer sends its model traffic through Amazon Bedrock, and he generates the add-in files for Outlook with a wizard. The company has also registered its own Microsoft Entra application for mailbox access. He was planning to open each generated file and paste the application's ID into the addresses by hand.

That hand edit is unnecessary. An organization that deploys Claude for Outlook through a third-party platform and generates its manifests with the setup wizard provides the client ID to the wizard as `graph_client_id` instead of editing the file. Kwame copies the client ID from his Entra app's Overview page and supplies it there.

Claude for Outlook is generally available through third-party platforms, such as an internal LLM gateway, Amazon Bedrock, Google Cloud Vertex AI, or Microsoft Foundry, and works there without Claude accounts.